The `model` setting, which names the model for new Claude Code sessions, sits in the middle of a precedence order. The `--model` flag takes precedence over the `ANTHROPIC_MODEL` environment variable, and both take precedence over `model` for one session, even a `model` from managed settings. An `availableModels` allowlist still applies to whatever they pick. Below `model` comes `ANTHROPIC_DEFAULT_MODEL`, which Claude Code uses only when nothing else selects a model.